**Can I add an MCP server's tools mid-conversation on the Claude API, and keep the tool list fixed afterward?**

Yes to both, in beta. Send two beta headers together:

- `inline-tools-2026-09-15`, which allows tool definitions inside a mid-conversation system message through a `tool_addition` block
- `mcp-client-2026-09-15`, the MCP connector's header

With both present, the definition in the `tool_addition` block can be an MCP toolset. It takes the place of the `definition` value here:

```
tool: {"type": "tool_definition", "definition": {...}}
```

The response then records the tool list fetched from each server in an `mcp_tool_listing` block. Sending that block back on later requests pins the list, so keep it with the conversation history that you resend.